# How to Roll Out Example Claude Code Settings to an Organization

These steps follow the advice in the README of `examples/settings`, a folder of sample Claude Code settings files in the anthropics/claude-code GitHub repository.

1. **Treat the examples as drafts.** They are meant mainly for organization-wide deployments and should be adjusted to fit. They are also community-maintained, they may be unsupported or incorrect, and responsibility for a correct configuration rests with you.

2. **Assemble the configuration.** Consider merging snippets from several example files to reach the configuration you want.

3. **Keep the syntax valid.** A settings file must be valid JSON.

4. **Test locally.** Before the file goes out to the organization, apply it to `managed-settings.json`, `settings.json` or `settings.local.json` and try it.

5. **Check where each property works.** The examples can be applied at any level of the settings hierarchy, but some properties have an effect only when specified in enterprise settings. Examples of these are `strictKnownMarketplaces`, `allowManagedHooksOnly` and `allowManagedPermissionRulesOnly`.

6. **Distribute through MDM (mobile device management).** To push the settings as enterprise-managed policy through Jamf, Iru (Kandji), Intune or Group Policy, use the deployment templates in the repository's `examples/mdm` folder, which the README links as `../mdm`.